**Some of our `@claude` runs on GitHub go on much longer than I'd like. Is there a way to limit how many iterations Claude gets?**

Yes. Pass `--max-turns` through the `claude_args` input of the Claude Code GitHub Action. It limits the number of conversation turns:

```yaml
- uses: anthropics/claude-code-action@v1
  with:
    claude_args: "--max-turns 5"
```

Here the limit is five turns, and you can choose a number that suits your tasks. A cap also helps with spending, because every run consumes both GitHub Actions minutes and tokens. For runaway jobs, combine it with a workflow-level timeout, and write specific `@claude` requests so that fewer turns are needed to finish the work.